**MCP tools with no `toolPolicy` entry**

A tool with no policy entry is one that the `toolPolicy` of its `managedMcpServers` entry doesn't cover. In Claude Desktop on 3P, the user controls Claude's calls to it. Outside Auto mode and bypass permissions mode, a prompt offers approval once, approval for the rest of the task (offered for tools that can modify data), or a standing approval, which is unavailable when `mcpPersistentAlwaysAllowEnabled` is `false`. Built-in connectors apply default policies to some tools, and the built-in web search and some read-only tools run without a prompt in the Claude tab.